Noor is a freelance developer whose booking site sometimes sends Zoom a burst of requests. Retrying immediately only earns more 429 responses, and she wants a simple way to wait sensibly.

The Zoom plugin's rate limiting guide, in Anthropic's knowledge-work-plugins repository, calls exponential backoff with jitter the simplest retry strategy for 429 responses. The delay doubles with each attempt, and jitter adds a random extra amount. Its JavaScript example, `callZoomAPI(url, options, maxRetries = 5)`, handles per-second limits this way:

```javascript
const baseDelay = Math.pow(2, attempt) * 1000;
const jitter = baseDelay * 0.2 * Math.random();
const delay = baseDelay + jitter;
await sleep(delay);
```

`attempt` starts at 0, so base waits run 1, 2, 4, 8 and 16 seconds, each with up to 20% added. `sleep` is a helper that resolves after the given milliseconds. After the last attempt, the function throws "Max retries exceeded for Zoom API".